**Getting an agent reply that a program can read by field**

When a scheduled agent's answer goes to a program, the reply should be a JSON object whose fields are known in advance. The Claude Cookbook scheduled repository reviewer, for instance, needs `review_id`, `verdict` and `findings` from its first review so that code can act on them. The Python Claude Agent SDK supports this by accepting a JSON schema that describes the object and delivering a reply that conforms to it. The schema goes in through the `output_format` option, and the result is read from `ResultMessage.structured_output`.